An agent pipeline that keeps only Claude's conclusions may find its API responses cluttered with nested `server_tool_use` blocks and their search results. Where a completed code execution call consumed those results, the pairs can be removed entirely. Expect no change in token usage: what Claude reads is the output of the code, not these blocks. On `web_search_20260318` or later, the Claude API web search setting to use is `"response_inclusion": "excluded"`:

```json
{"type": "web_search_20260318", "name": "web_search", "response_inclusion": "excluded"}
```